**`backgroundTaskId` and `timedOutAfterMs` on `BashOutput` (TypeScript Agent SDK)**

`backgroundTaskId` and `timedOutAfterMs` are optional fields on `BashOutput`, the `Bash` tool's result in the TypeScript Agent SDK. `backgroundTaskId` is present for background commands. `timedOutAfterMs` holds the timeout in milliseconds, and it is set when the command reached its timeout and moved to the background rather than starting there explicitly. `timedOutAfterMs` requires Claude Code v2.1.210 or later.

```typescript
type BashOutput = {
  // other fields omitted
  backgroundTaskId?: string;
  timedOutAfterMs?: number;
};
```